A developer at an online-course platform holds the admin role and wants to run organization commands from a terminal, separately from his everyday sign-in.

With the latest `ant`, the Claude API's command-line tool, he signs in under a dedicated profile (a named, stored sign-in). Because these commands alter environment variables, he runs them in a shell reserved for administration:

```bash
ant profile list

unset ANTHROPIC_API_KEY

ant auth login --profile admin --admin
export ANTHROPIC_AUTH_TOKEN=$(ant auth print-credentials \
  --profile admin --access-token)
```

The first command marks the active profile with an asterisk, and he writes it down to switch back afterwards. Unsetting the key matters because the SDK and CLI prefer it over the token. `--admin` requests `org:admin` on top of the scopes that a sign-in asks for anyway. The last command exports the admin token for that shell.